Grace leads engineering at a home-care provider and is drafting the team's tooling plan. An Owner has turned on Claude Code cloud sessions for their Claude Enterprise organization, which has the unified HIPAA configuration applied. She'd like automated reviews of code and sessions on the company's own infrastructure, and she asks the Owner to find the switches.

There are none to find. Under the unified HIPAA configuration, four things stay unavailable even after cloud sessions are on:

- `/big-bets`
- Code Review
- ultrareview
- self-hosted environments

No setting turns them on. That makes them different from cloud sessions, cloud scheduled tasks, and Remote Control, which an Owner can turn on once the unified configuration is applied. Grace leaves all four out of her plan and tells the Owner to stop searching the admin pages.